**Q: I enabled "Skip reviews of Steward's own pushes", so my understanding was that PR Steward could never trigger a paid review again. Yet one ran right after its last push. What did I miss?**

The switch has exceptions. Even with **Skip reviews of Steward's own pushes** on, a push from PR Steward can still start a billed review from Code Review.

One example is a review in progress: PR Steward pushes while a review of the pull request is queued or running. Another is an unreviewed commit from someone else: PR Steward pushes on top of a commit that another person or account pushed and that Code Review hasn't finished reviewing.

These two are examples and not a complete list. Check the pull request's timeline to see whether either one matches your case.